`ANTHROPIC_AUTH_TOKEN` is the environment variable that holds the `org:admin` access token when the `ant` CLI or an Anthropic SDK, such as Python, TypeScript, C# or Go, calls the Admin API for customer-owned storage in the Enterprise Frontier Safeguards (EFS) beta. Unset `ANTHROPIC_API_KEY` as well, because the CLI or SDK sends the API key when both variables are set.

```bash
export ANTHROPIC_AUTH_TOKEN="your-org-admin-access-token"
unset ANTHROPIC_API_KEY
```